**How to prepare for a customer meeting with Draup for Sales**

Draup for Sales is a plugin in the Claude marketplace for B2B sellers. According to Draup's listing, it puts Draup's account and market intelligence inside an AI assistant, so a seller asks questions about a company there rather than moving between tools, and the answers are grounded in Draup's proprietary data. Preparing for a meeting in minutes is the first typical use that the listing names, and two others fit the same task: finding the right decision makers and spotting why-now triggers. One possible sequence follows.

1. **Ask what the company's board cares about.** Draup for Sales reports strategic priorities at board level. Each priority comes with the incumbents (the vendors already in place) and the technology tied to it.

2. **Ask who the buyers are.** The plugin lists key executives with their functions and their budget influence. It also reports recent executive arrivals and exits, which shows whether the people in those roles have changed.

3. **Ask what has happened at the company.** Signals, in Draup's terminology, are news and events about an account, such as launches, partnerships, acquisitions, investments and leadership changes. A seller can look among these for a why-now trigger, meaning a reason to raise a topic at this moment.

Draup's listing gives two further typical uses beyond meeting preparation: mapping incumbents before a displacement play, and prioritizing a territory.